**Allowing the redirect after a Claude button form submission**

When a user presses a form-based sign-in or Linked billing button for Claude Platform OAuth (beta), the form submits to the app's own back-end route, and that route then redirects to `https://auth.claude.com`. The site's Content Security Policy has to account for that second destination in one case: when it restricts form submissions with its own directive. The fix is to add the host to that directive, `form-action`, alongside its existing values.

```text
form-action <existing values> https://auth.claude.com
```